The trust-and-safety lead at a tutoring marketplace wants readable records of what was asked and answered, along with safety findings for customer requests. The engineers are choosing which cloud storage bucket to hook up and are inclined to pick any spare one.

For a company that connects its own bucket to offer Enterprise Frontier Safeguards (EFS) on Claude Platform, the bucket should be able to receive Transcripts and Safety Cases. Transcripts are readable copies of prompts and responses. Without such a bucket, the company gets no Safety Cases for requests that carry a user profile ID.

The engineers should therefore confirm that the bucket can receive both before connecting it. This step is skipped only when all of the company's customers hold their own key and bucket.